**Shell-form hook commands and `userConfig` values in Claude Code plugins**

A shell-form hook command is a plugin hook command that Claude Code passes to a shell, and it rejects `${user_config.*}` references to the values a user saved through `userConfig`. Two routes still deliver a value to the hook. One is to switch it to exec form with `args`, where `${user_config.KEY}` is substituted. The other is to keep the shell form and read `CLAUDE_PLUGIN_OPTION_<KEY>` from the hook's environment, with the option key uppercased.